**Q: Why isn't `inference_data_privacy` coming through when I read `anthropic_beta_workspaces` with the Anthropic Terraform provider?**

Check your `betas`. Terraform reads this attribute only if `efs-2026-10-01` is in that list:

```hcl
data "anthropic_beta_workspaces" "all" {
  betas = ["efs-2026-10-01"]
}
```

The attribute describes where a Workspace's retained inference data and transcript copies go, and whether Anthropic's human review applies. With the beta value in place, some parts may still be empty. `safeguards_storage` is included even if your organization doesn't have External Storage enabled. Each of the other nested attributes, `human_review` and `transcripts_storage`, has a value only if the corresponding feature is enabled.